**Design note: one tool runner concept, different shapes per SDK**

A team with services in several languages can use the tool runner, Anthropic's beta SDK helper for running tools when Claude calls them, in Ruby, PHP, Java, Go, C#, TypeScript and Python. The code differs by language, so a shared design should record those differences.

*Python.* The method is `tool_runner`, and iterating over the runner produces each message. Here `client` is an `Anthropic()` instance, and the two tools are functions decorated with `@beta_tool`.

```python
runner = client.beta.messages.tool_runner(
    model="claude-opus-5-6",
    max_tokens=1024,
    tools=[get_weather, calculate_sum],
    messages=[{"role": "user", "content": "What's 15 + 27?"}],
)
for message in runner:
    print(message)
```

*TypeScript.* The method is `toolRunner`, and awaiting it gives the final message. `getWeatherTool` is a tool defined with `betaZodTool()`, and `client` is `new Anthropic()`.

```typescript
const finalMessage = await client.beta.messages.toolRunner({
  model: "claude-opus-5-6",
  max_tokens: 1024,
  tools: [getWeatherTool],
  messages: [{ role: "user", content: "What's the weather like in Paris?" }]
});

for (const block of finalMessage.content) {
  if (block.type === "text") {
    console.log(block.text);
  }
}
```

*C#.* Every tool is a `BetaRunnableTool` object. Its `Definition` carries the JSON schema, and its `Run` delegate is the code executed when Claude calls the tool.

*Results.* What a tool may return depends on the SDK's tool signature. A result is either a string or content blocks of the text, image or document kind, which makes multimodal results possible. A plain string is delivered as a single text content block.